A team building a gateway that accepts identity tokens from Claude Tag has two verification rules to follow. An unfamiliar claim in a token must be ignored, so the verifier shouldn't reject a token merely for containing one. And the signature check needs to support a single algorithm, because Federated agent access signs its tokens with ES256 and nothing else.